A long-running agent eventually needs a smaller history, and the goal is to shrink it while restarting the Claude API prompt cache as rarely as possible. Trimming on the client at each turn fails that goal, since every turn then brings a restart. Two server-side features limit restarts to the specific calls where history actually shrinks. One is context editing, which restarts the cache when it clears content. The other is server-side compaction, which does so when it writes a summary.